**Q: Wouldn't it be faster to embed big skills straight into the bootstrap response for the Claude M365 add-ins? One request instead of many.**

For large skills, embedding works against you. An entry in the `skills` array from your bootstrap endpoint (Claude for M365 on a third-party platform such as Bedrock, Vertex AI, Foundry, or an LLM gateway) can carry inline `content` or a `url`. Inline `content` is part of the bootstrap response, so it counts toward the 10-second limit on bootstrap calls.

A `url` moves that weight out of the response. The add-in downloads skill URLs after the bootstrap call, and only for the skills that it keeps, which are the first 200 names.

```json
{
  "name": "board-report",
  "description": "Builds the board report",
  "url": "https://skills.example.com/board-report.zip"
}
```